**Questions operators ask about MCP result storage in self-hosted Claude Managed Agents**

Model Context Protocol (MCP) servers give agents tools for working in other systems, such as an issue tracker. In self-hosted Claude Managed Agents, your own server connects to those MCP servers from inside your network, so it is also the component that receives and stores what their tools return. Access to the self-hosted product is requested through your Anthropic account team.

*How much of one tool result can my server keep?*

The ceiling is 8 MiB. Your server stores an MCP tool result up to that size.

*If the whole result is stored, does the model see all of it?*

Not necessarily. Long results are shortened, so the amount stored and the amount read can differ. A 5 MiB export from an internal tool is under the ceiling, yet the model might read only a portion of it. Treat the 8 MiB figure as a statement about storage, not as a promise about what reaches the model.

*Can I make the server keep less than 8 MiB?*

Yes. The MCP server settings include `mcp.max_result_bytes`, which governs how much of a tool result is stored. Lower the value and your server stores less.

*Is that the same setting that decides which MCP servers are reachable?*

No. Reachability comes from `mcp.allowed_hostnames`, an allowlist that starts empty. Your server connects only to hosts on that list, and each entry is an exact hostname that doesn't cover its subdomains. The two settings share the `mcp` prefix but answer different questions: `mcp.allowed_hostnames` says where the server may connect, and `mcp.max_result_bytes` says how much of a returned result it stores.